**`runner/runner.mjs` in the claude-quickstarts Vercel demo**

`runner/runner.mjs` is the program that runs inside each Vercel Sandbox in the Vercel self-hosted sandbox demo of Anthropic's claude-quickstarts repository. It is the Anthropic TypeScript SDK's `EnvironmentWorker.handleItem()`, used with the default toolset. That toolset has six tools: `bash`, `read`, `write`, `edit`, `glob` and `grep`. They operate against the sandbox's real filesystem.